**So if Claude makes an animation through the Jitter connector, I can still open it and tweak it myself afterward, correct?**

Correct. According to the Jitter connector's listing in the Claude marketplace, "Everything Claude creates is a fully editable Jitter file." You open that file in Jitter, the motion design platform, and do three things with it there: refine it, preview it and export it. If Claude drafts an animated announcement for a new feature, for example, the result is a Jitter file that you can keep polishing in Jitter's timeline before you export the finished content.